**What separates `voyage-4`, `voyage-4-large` and `voyage-4-lite`? The names tell me little.**

These are Voyage AI's three recommended models for general-purpose embedding, and each targets a different priority:

- `voyage-4-large` gives the best quality.
- `voyage-4-lite` has the lowest latency and cost.
- `voyage-4` offers balanced performance.

All three have a context length of 32,000 and default to 1024 dimensions, with 256, 512 and 2048 also available. You select one through the `model` argument in the `voyageai` Python package:

```python
import voyageai

vo = voyageai.Client()
result = vo.embed(["Sample text 1"], model="voyage-4-lite", input_type="document")
```

For retrieval, keep `input_type` set to `"query"` or `"document"`. Legal, finance and code tasks have separate domain-specific models.